A finding in the Claude Security plugin's `CLAUDE-SECURITY-RESULTS.md` opens with a heading like this:

```markdown
### F1 — <title> (HIGH, confidence medium)
```

Impact comes first because it decides priority. Where gives the file:line, function and CWE id. Link to the change appears only for changes or commit scans. What names the untrusted source, the dangerous operation and why nothing stops it. A concrete Exploit scenario and Preconditions follow, then Fix, aimed at the root cause at the sink rather than one caller, and Verification, stating how many of 3 lens verifiers confirmed.